An engineering manager bringing six colleagues to Anthropic's conference wants to brief them on drinks, vaping and livestreaming, since one of them likes to broadcast talks to friends. The Code with Claude Code of Conduct treats each of these. Photographing, recording or streaming a session marked as confidential without authorization is unacceptable. So is carrying an open alcohol container outside designated areas, being excessively intoxicated, or smoking or vaping anywhere not designated for it. Her briefing can add the remaining items of this kind: possessing any illegal substance, and destroying or vandalizing personal property, venue property or conference materials. The list of unacceptable behaviors further includes any unlawful act and any behavior that violates venue rules or instructions from conference staff, so the team has to follow the venue's own rules alongside the Code of Conduct.